**Annotations land in the wrong spot, yet every call succeeds**

A labeling tool draws boxes around objects that the model locates. Following a move from Claude Haiku 4.5 or Claude Sonnet 4, 4.5 or 4.6 to Claude Sonnet 5.6, the boxes are misplaced, though nothing has failed. Inspect the scaling math for the older ceilings of 1,568 pixels and 1,568 visual tokens, which can corrupt points and boxes silently. Replace them with a long edge of 2,576 pixels and 4,784 visual tokens, the per-image limits of Claude Sonnet 5.6.